Totals that fail to sum, percentages that fail to add up and growth rates that disagree with their endpoints are calculation errors in a pitch deck. Mixing $M with $MM is a unit-style inconsistency, and unlabeled or misaligned FY, LTM and quarterly figures are a time-period problem. Claude is told to verify all three areas, in addition to whatever the extraction script reports, under the number consistency step of ib-check-deck, the presentation checker in Anthropic's anthropics/financial-services repository.